On his Mac running macOS 27.3, Ravi finds that Claude's clicks and keystrokes work only some of the time. During setup he had clicked **Choose Apps**, because it looked like the more cautious option.

That choice explains the symptom. Computer use in the Claude Code CLI needs the Accessibility permission to click, type and scroll, and on macOS 27.3 or later Claude can't click or type reliably after **Choose Apps**. To repair it, Ravi opens **System Settings > Privacy & Security > System & App Protection Override**, removes his terminal app from the list and adds it again with **+**. This time he clicks **Override System Protections**. A first-time setup follows the same path without the removal: click **+**, add the terminal app, click **Override System Protections**. He should know the reach of that button, since it lets the terminal app control the whole Mac.